Leaving policies unset in the Claude Managed Agents (beta) API yields `always_allow` for the agent toolset and custom tools and `always_ask` for MCP toolsets, so the server evaluates nothing until you opt in. (On Amazon Bedrock, a policy-less agent or MCP toolset receives `auto`, or `always_ask` where that is unavailable.) You can opt in at three places: a toolset's `default_config` for all its tools, a `configs` entry for a single tool, or a custom tool's definition. Each takes the same setting, shown here for one tool in Python:

```python
{"name": "bash", "permission_policy": {"type": "auto"}}
```